**Pressing Command, Windows or Ctrl only while the mouse acts**

Sometimes a modifier should be down for exactly one click or scroll and then let go. Claude API computer use expresses this inside the mouse action itself, with the values `shift`, `ctrl`, `alt` and `super`, the last meaning the Command or Windows key. A `+` joins several, as in:

```json
{ "name": "left_click", "toolset_name": "computer", "input": { "coordinate": [500, 300], "text": "ctrl+shift" } }
```

Replacing the value with `"shift"` gives a shift+click, useful for extending a selection. Holding a key for a number of seconds is a different job, done by `hold_key`. In `computer_toolset_20260801`, the parameter is the optional `text` on the click members, `left_click_drag` and `scroll`.